Rafael administers repositories for a university IT department. A colleague proposes a weekly automated upkeep job, and Rafael wants to see exactly what access it asks for before he merges it.

The job comes from the weekly maintenance example in the Claude Code Action solutions guide (`docs/solutions.md` in `anthropics/claude-code-action`). It grants four write permissions and checks out with `actions/checkout@v6` at `fetch-depth: 0`:

```yaml
permissions:
  contents: write
  issues: write
  pull-requests: write
  id-token: write
steps:
  - uses: actions/checkout@v6
    with:
      fetch-depth: 0
```

The tools Claude is allowed are set through `claude_args`:

```yaml
claude_args: |
  --allowedTools "Read,Bash(npm:*),Bash(gh issue:*),Bash(git:*)"
```

That list covers `Read` plus `npm`, `gh issue` and `git` commands through Bash, which the guide calls "Comprehensive tool permissions for analysis". For comparison, the guide's PR review checklist example uses `contents: read` and `fetch-depth: 1`.